**Cheat sheet request: what applies when no policy is set**

*Can someone give me the out-of-the-box permission behavior per tool type in Claude Managed Agents? I keep mixing them up.*

The default in Claude Managed Agents (beta) follows the kind of tool:

| Tool kind | API default | Effect |
| --- | --- | --- |
| Agent toolset | `always_allow` | Calls run without a check |
| Custom tools | `always_allow` | Calls run without a check |
| MCP toolsets | `always_ask` | Each call waits for approval |

MCP toolsets are therefore the only kind that pauses by default in the API. Amazon Bedrock is an exception. There, an agent toolset or MCP toolset that a request sends with no permission policy gets `auto`, where the server allows, denies, or asks you, and it gets `always_ask` where `auto` isn't available.